Priya, a data analyst who switches between a MacBook and a Windows laptop, ran the Claude Code installer on both and watched it stall. Before blaming the installer, she wants to know whether her machines can reach the place it fetches files from.

That place is `downloads.claude.ai`, and one header request tests it. On macOS or Linux she runs:

```bash
curl -sI https://downloads.claude.ai/claude-code-releases/latest
```

The same line fails in Windows PowerShell for an unrelated reason. There, `curl` is an alias for `Invoke-WebRequest`, and that cmdlet rejects the `-sI` flags. Typing the executable's full name bypasses the alias:

```powershell
curl.exe -sI https://downloads.claude.ai/claude-code-releases/latest
```

If the first line of the response carries a `200` status, that laptop reached the Claude Code download server.